**I copied a Bash hook from a teammate's setup to my Windows laptop, and Claude Code says `PowerShell started no program`. Do I have to rewrite it in PowerShell?**

No rewrite is needed. On Windows without Git Bash, Claude Code runs a shell-form hook that has no `shell` set in PowerShell, and a script written for Bash can fail there. Give Claude Code a Bash to use instead. Install Git for Windows from https://git-scm.com/downloads/win. If Git Bash is already installed but in a place where Claude Code doesn't find it, set `CLAUDE_CODE_GIT_BASH_PATH`. After either change, start a new Claude Code session.